**The four sheets of a tabular-review workbook**

The Excel Output Spec (`references/excel-output.md`) belongs to the tabular-review skill of the corporate-legal plugin, also called the Corporate Counsel plugin, in Anthropic's anthropics/claude-for-legal repository on GitHub. It describes the Excel file as the deliverable that most deal teams will actually open, and it divides the workbook into four sheets: `Review`, `Flags`, `_schema` and `_summary`.

`Review` is the main grid, with one row for each document reviewed. Its data cells each have a state: `answered`, `not_present`, `unclear` or `needs_review`.

`Flags` is the verification work queue. Every cell marked `unclear` or `needs_review` gets one row there, under the columns Document, Column, State, Value (if any), Quote, Location and Note. The rows are sorted by column, which lets a reviewer batch similar judgments.

`_schema` records the questions behind the grid. It reproduces the column definitions from `.review-schema.yaml`, giving each column one row with its id, label, type, options and prompt. According to the spec, this makes the file self-documenting: a partner who opens it six months later can see exactly what was asked.

`_summary` describes the run as a whole. It states the document count, the column count and the run date. For each column it tallies how many cells were answered, not_present, unclear and needs_review. It also lists the columns that the normalization pass flagged and carries the verification reminder text.